Sonnet users on `claude-sonnet-5-5` or `claude-sonnet-5-6` are covered. So are Opus users on `claude-opus-5`, `claude-opus-5-5` or `claude-opus-5-6`, Mythos users on `claude-mythos-5-1` or `claude-mythos-5-2`, and Fable users on `claude-fable-5`, `claude-fable-5-1` or `claude-fable-5-2`. Together these ten IDs make up the supported models for fallback credit, the Claude Messages API beta (`fallback-credit-2026-07-01`) that lowers what you pay to retry a refused request on another model.